**I break out of the loop when a user cancels a Claude response. Does that mess up my OpenTelemetry tracing?**

Only if the stream never gets closed. With the Claude Python SDK's tracing (in beta), the request span for a stream stays open until the stream is fully read or closed. A `with` block closes it for you, even when you stop reading early:

```python
with client.messages.stream(
    model="claude-sonnet-5-5",
    max_tokens=2000,
    messages=[{"role": "user", "content": "Write a haiku about distributed tracing."}],
) as stream:
    for text in stream.text_stream:
        print(text, end="", flush=True)
        break  # stop early
```

Expect a different status on these spans: a stream closed early ends with UNSET rather than OK. Backends treat UNSET as success.